Hannah works in procurement at a logistics firm. The marketing department has chosen a product to help the brand in AI search, and Hannah must work out how to purchase it. Her company has already committed to spending with Anthropic, and she wants to know whether that commitment can go toward the purchase.

The product is the AirOps AI Marketing Platform, and it is available through the Claude Marketplace. Its listing says, "If you have an existing Anthropic commitment, you can apply it here." The condition is that the commitment already exists, which is true for Hannah's firm, so she can apply it to the AirOps platform. For the next step, the listing says, "Contact our team to find the right path for your organization."